Priya freelances across several client repositories. Whenever she moved a Claude Code session from one client's folder to another, she quit and reopened the conversation with `--resume`, because that was when the new folder's hooks and skills began working.

That restart stopped being necessary with Claude Code 2.1.246 (August 25, 2026), which improved `/cd`, the command that moves a session to another directory. Since that release, the new directory's project settings, hooks, `.mcp.json` servers, skills and agents take effect right after the move instead of on `--resume`. Priya runs `/cd` to switch to the next client's folder and keeps working. One step remains: MCP servers listed in the new directory's `.mcp.json` file still sit behind the usual approval prompt, so she has to approve them there.